**Having a model or an MCP server handle a Claude Code hook event**

If a hook's decision should come from a Claude model in a single turn, returned as JSON, the handler to use is a prompt hook, declared with `type: "prompt"`. If the event should instead trigger a tool on an already configured MCP server, use an MCP tool hook, declared with `type: "mcp_tool"`. Either one goes in the inner `hooks` array of a matcher group.